**Two network changes, one of them an Owner's**

Before a Claude Enterprise MCP tunnel is deployed, the network may need attention in two places. The firewall must let DNS through and allow outbound traffic to the required hostnames over TCP 443. The address that the deployment or its forward proxy exits from may also need to be registered, a task for an Owner. That second change matters only when the organization uses an IP allowlist.